`issuer_id` and `target.service_account.service_account_id` on an `anthropic_federation_rule` should be set by Terraform reference, not as literal strings. References make Terraform destroy the rule before the issuer or service account. The order is needed because the Claude API can't archive either one while a rule that isn't archived refers to it.

```hcl
issuer_id = anthropic_federation_issuer.github.id
target = {
  service_account = { service_account_id = anthropic_service_account.ci.id }
}
```